**Build before probing the copilot-kit-ag-ui server**

Order matters when testing Anthropic's copilot-kit-ag-ui demo from the claude-quickstarts repository: `npm run build` comes first, and probes against `npm start` come second. Without a build, the server does not serve static files such as the `index.html` page of the CopilotKit finance assistant. The condition that switches static serving on, according to the demo's `verify` skill, is the existence of the `web/dist` directory.